**Does the Field monitor deployment come with a vault ID filled in for Notion?**

The agent uses Notion, so I expected a value there. Mine is blank. Did I copy it badly?

**Answer:** Your copy is correct. In the Field monitor quickstart for Claude Managed Agents, the deployment file, which configures the weekly run, ships with an empty list:

```yaml
vault_ids: []
```

The Notion MCP server, the external tool server behind the agent's Notion toolset, is declared in the agent definition, `agent.md`:

```yaml
mcp_servers:
  - name: notion
    type: url
    url: https://mcp.notion.com/mcp
```

The two settings live in different files. The agent names the Notion server and its URL, while the deployment includes the `vault_ids` field with no entries in it.